Before launch, the engineer behind a travel insurance quoting assistant asks a pointed question: if `claude-opus-5-6` produces a malformed call to a tool that runs server-side, does the tool still execute?

With strict tool use on the Claude API (`strict: true`, which holds inputs to a JSON Schema), a strict server tool runs only on a call that matches. Code execution is the exception to that rule, so it shouldn't be assumed to be gated the same way. A second case applies when Inference hooks govern the request. There, a mismatched strict call, meaning one that doesn't fit its schema or names a client tool absent from the request, can end the response with `schema_enforcement_failed` instead of running server tools or MCP tools. The assistant should discard a response with that stop reason and run none of its calls.